**Q: For a usage dashboard I'm adding `gen_ai.usage.input_tokens` to the cache read and cache write attributes on Claude spans to get total input. The totals look too high. Why?**

You're counting cached tokens twice. On Claude API and Anthropic SDK OpenTelemetry spans, `gen_ai.usage.input_tokens` already includes cache reads and writes. These integer attributes describe usage:

- `gen_ai.usage.input_tokens`: input tokens, with cache reads and writes included
- `gen_ai.usage.output_tokens`: output tokens
- `gen_ai.usage.cache_write.input_tokens`: tokens written to the prompt cache
- `gen_ai.usage.cache_read.input_tokens`: tokens read from the prompt cache

Each value covers the span's own step, for example the request or the model request, so pay attention to which spans you sum over.